"Search Then Inspect Recording Resources" is a pattern from the zoom-mcp skill in the partner-built Zoom plugin of Anthropic's knowledge-work-plugins repository. It chains two Zoom MCP (Model Context Protocol) tools: `search_meetings` comes first, and `get_recording_resource` follows with `meetingId` set to the meeting ID or UUID. The skill says to use it when the user needs transcript-capable or playback-oriented resources after the target meeting has been identified.

```text
Step 1:
search_meetings
  q: "all hands"
  from: "2026-03-01"
  to: "2026-03-06"

Step 2:
get_recording_resource
  meetingId: "MEETING_ID_OR_UUID"
```